**Scheduled job exits with a to-do list instead of finished work**

*Claude Fable 5, fully automated, no human attached. Occasionally the last message is just "next steps". What should the prompt say?*

Add a system reminder that spells out the situation. Tell Claude Fable 5 that the user isn't watching in real time and can't answer mid-task, and that reversible actions following from the original request should go ahead without asking. Then include a check on its closing paragraph:

```text
Before ending your turn, check your last paragraph. If it is a plan, an analysis, a question, a list of next steps, or a promise about work you have not done ("I'll…", "let me know when…"), do that work now with tool calls. End your turn only when the task is complete or you are blocked on input only the user can provide.
```